**I just need spend limits for a handful of teammates. Do I really have to page through the entire company and filter it myself?**

You don't. The Claude API's List Effective Spend Limits endpoint (`GET /v1/organizations/spend_limits/effective`, beta, available to Claude Enterprise organizations only) has an optional `user_ids[]` query parameter that limits the report to the members you list. Identify each one by tagged user ID, the identifier that begins with `user_`.

```bash
curl -G https://api.anthropic.com/v1/organizations/spend_limits/effective \
    --data-urlencode "user_ids[]=user_01WxYzAbCdEfGhJkMnPqRsTu" \
    -H 'anthropic-version: 2026-10-21' \
    -H "Authorization: Bearer $ANTHROPIC_API_KEY"
```

A single request accepts at most 100 IDs. For a longer list, split it into batches of 100 or fewer and make one call per batch.